Anthropic's `/seo-audit` skill, in the Marketing plugin of anthropics/knowledge-work-plugins, uses content gap analysis to identify what a content strategy is missing. It looks for topics and keywords competitors rank for that the site does not cover, and for content types competitors use that the user doesn't, such as guides, comparison pages, glossaries, tools and templates. It also finds funnel gaps at the awareness, consideration and decision stages of the buyer journey, and topic cluster opportunities to build pillar pages with supporting content.